Most of the deck that Claude built for an education researcher works well, but slide 7 crams a dense chart of test scores next to too much text. She is tempted to start the whole deck over.

A follow-up prompt in the same Claude.ai conversation is enough. When one slide isn't communicating effectively, she names it, says what it should convey and requests alternative approaches. For example: "Slide 7 feels cluttered and the data visualization isn't clear. Here's what I want to communicate: scores rose most among students who attended tutoring. Can you suggest three different visual approaches? I'll pick the one that fits best." Asking this way iterates on the first output, and the choice among the alternatives that Claude suggests stays with her.